Tomasz leads a bid team at a logistics company. One engineer seems buried in technical questions while two colleagues have little to do, and he wants to see what is outstanding before he shifts work around.

The Loopio plugin for Claude covers this under what Loopio's Claude Marketplace listing calls "SME Collaboration," where SME stands for subject matter expert. Loopio is an RFP and proposal response platform, and the plugin lets users do three things as a team: browse their Loopio projects, review questions and entries, and coordinate workloads across the team. Tomasz can look through the open projects with Claude, read the questions and entries in each, and use that picture to coordinate who handles what. His company needs an active Loopio subscription for the plugin to work.